# Troubleshooting: everyday snags in a Claude in Excel session

**The sidebar doesn't open.**
Confirm that Claude in Excel has been installed from Microsoft AppSource, then check the key combination. Windows uses Ctrl+Alt+C. Mac uses Ctrl+Option+C.

**The chart isn't what you had in mind.**
Say so in the conversation, since Claude in Excel rebuilds a chart when the first attempt misses. This request names both the chart type and each component:

```
Create a waterfall chart showing the Q3 deferred revenue rollforward—beginning balance, bookings, revenue recognized, adjustments, and ending balance.
```

**A table appeared that you didn't ask for.**
If it showed up along with a chart, it may be a helper table. Claude in Excel creates these when they are necessary to build the visualization.

**The workbook has no way to track which contracts have been tested.**
You don't have to build the column by hand. Claude in Excel adds status indicators, legends and new calculations from a description:

```
Add a check mark column showing testing status for each contract. Use ✓ for tested, IP for in progress, and NP for not yet started. Add a legend at the bottom.
```

**You lost track of problems Claude raised earlier.**
After a detour into columns and charts, the first findings may be far up the thread. Context carries through the conversation, so a message such as "Let's go back to the issues you identified" is enough. Claude in Excel recalls what it flagged, and you neither restate the issues nor have it read the model again.